**Q: I'm writing a Claude Code slash command that needs the shell for git and nothing else. How do I express that, and what other tool patterns are there?**

Use `Bash(git:*)` in the `allowed-tools` frontmatter field, which specifies the tools a slash command can use. The command-development skill in Anthropic's plugin-dev plugin describes that pattern as Bash with git commands only. It lists two other patterns. `Read, Write, Edit` names specific tools, and `*` means all tools, which the skill says is rarely needed. Named tools and the git pattern can sit in one value, as in the skill's security review example:

```yaml
---
description: Review code for security issues
allowed-tools: Read, Grep, Bash(git:*)
model: sonnet
---
```